**Questions and answers: Claude traffic that Anthropic's fixed IP ranges don't describe**

Anthropic publishes fixed outbound addresses (which it connects from) and fixed inbound addresses (which your network connects to). Several cases need different handling.

*Where does Claude's hosted browser connect from?*
It uses the addresses given under the `Claude-Agent` entry at claude.com/.well-known/sail. Those addresses can change over time, so consult that list when you need current values.

*My OpenTelemetry collector receives traces from Claude Platform on AWS. Can I allowlist the fixed outbound ranges?*
Those ranges won't match. On Claude Platform on AWS, OpenTelemetry trace deliveries are sent from other addresses, and these can change.

*Are traces the only exception?*
No. Some calls on Claude Platform on AWS, and on some other clouds and regions, come from addresses that aren't listed and that may change.

*Do my API requests on Claude Platform on AWS go to Anthropic's inbound ranges?*
They don't. They're sent to `aws-external-anthropic.{region}.api.aws`, where `{region}` stands for the AWS region of your workspace. That endpoint resolves to AWS IP address ranges, which AWS publishes at https://docs.aws.amazon.com/vpc/latest/userguide/aws-ip-ranges.html.

*What about Claude Models on Google Cloud (Anthropic managed)?*
API requests there reach Anthropic by way of Google Cloud's gateway, `claude.googleapis.com`, which forwards them. Allowing Anthropic's inbound addresses does nothing for those requests, because your network's connection is to the cloud provider's endpoint.